Microsoft Entra ID tokens can authenticate a self-hosted Claude Managed Agents server to a model gateway, the service that takes its model calls under `inference.provider: gateway`. The server's own Azure identity receives the tokens, and the server has to know which scope to ask for. That scope always ends in `/.default`. What comes before the suffix identifies the gateway's app registration, by application ID URI or by application ID. Select this method with `inference.credentials.supplier: azure`, then put the scope in `inference.credentials.azure.scope`, whose environment variable is `CMA_INFERENCE__CREDENTIALS__AZURE__SCOPE`. The `azure` supplier makes the scope mandatory.